**desk_agent (Claude Cookbooks)**

`desk_agent` is a package at `latency_optimization/desk_agent` in the anthropics/claude-cookbooks GitHub repository, and it is the eval behind the latency cookbook. It models a desk assistant for auto claims at Acme Insurance, a made-up insurer. Every person, shop, claim and policy in its data is invented. In each task an adjuster hands the assistant one job about one claim. The assistant follows a long policy manual in its system prompt, looks things up with tools, and finishes by calling the task's recorder tool.